**How wide an area can serve a Claude request on Google Cloud?**

One region, one continent-scale geography, or anywhere with capacity: these are the three scopes a request can have on Claude Models on Google Cloud (Google managed). Traffic confined to `"europe-west1"` or `"us-east5"` alone is using a regional endpoint. Traffic that may land in any European Union region (`"eu"`) or any United States region (`"us"`) is using a multi-region endpoint. Traffic that goes to whichever region has available capacity is using the global endpoint.